**Q: Every time I open an AI chat I end up re-explaining what I teach, who my kids are and what I'm trying to do. Does Anthropic's teacher course have a fix for that?**

Yes. In the Claude Academy course "AI Fluency for pK–12 educators," you build a reusable context document, which captures your role, your students and your goals for use in future AI collaborations. The first part of the course, "Introduction and AI Fluency framework," also has you articulate your values, goals and constraints so that every future AI interaction starts from the right context.